**Why status alone can't explain a refused domain entry change in Claude Tag**

Three different domain errors share status `400` in the Claude Tag API, so a client that edits a Bundle's domain entries needs the error code to tell them apart. A protected entry gives `domain_read_only`, a full Bundle gives `domain_limit_exceeded`, and a host blocked by an entry that the API can't change gives `credential_host_restricted`. A duplicate entry stands out with `409` and the code `domain_already_exists`. Access to this beta API is restricted to Claude Enterprise organizations.